The Zoho CRM MCP server in the Claude marketplace lists 24 tools. They cover seven kinds of objects in Zoho CRM: the organization, modules, fields, layouts, users, records and notes. Examples from the list include Get_Organization, Get_Modules, Create_Field, Get_Layout, Update_User, Search_Records and Create_Notes.